An accountant-turned-developer is storing an exchange-rate provider's token so that her expense-report agent can use it from shell commands. Her self-hosted Claude Managed Agents server keeps refusing the request that creates it.

She is creating an environment variable credential, which leaves a placeholder in the sandbox while the egress gateway adds the real value to requests. A self-hosted server applies rules of its own to these credentials, and it answers a violation with a `400` error that names the field at fault. Two of the rules are worth checking first:

- `networking` has the type `limited`, and each host under `allowed_hosts` also appears in the server's `egress.allowed_hostnames` list.
- `injection_location` is present, and its JSON value is exactly this:

```json
{"header": true}
```

Omitting `injection_location` is itself a violation. The server has further rules, so the field named in the error shows where to look.